"Quick Probes" is step 6 of the webhooks runbook in the partner-built Zoom plugin of Anthropic's knowledge-work-plugins repository. It suggests three short tests for a Zoom webhook receiver. A local test payload verifies the signature path. A Zoom test event reaches the endpoint and is logged. The logs show no repeated non-200 responses.